# Anatomy of a TypeScript desktop driver for Claude's computer use tool

The computer use tool lets Claude see screenshots of a desktop and operate the mouse and keyboard. In Anthropic's TypeScript SDK, the computer toolset class (in beta) connects Claude to a desktop through a *driver*, the code that actually operates the machine. A driver you write extends `BetaAbstractComputerToolset20260801`.

```typescript
import {
  BetaAbstractComputerToolset20260801,
  type BetaComputerCursorPositionResult,
  type BetaComputerToolsetOptions,
  type BetaScreenshotResult,
  type BetaToolsetCallContext
} from "@anthropic-ai/sdk/helpers/beta/toolsets";
import type {
  BetaComputerCursorPositionInput,
  BetaComputerScreenshotInput
} from "@anthropic-ai/sdk/resources/beta";

class MyDesktop extends BetaAbstractComputerToolset20260801 {
  constructor(
    private display: Display,
    options: BetaComputerToolsetOptions = {}
  ) {
    super(options);
  }

  protected override async screenshot(
    ctx: BetaToolsetCallContext,
    input: BetaComputerScreenshotInput
  ): Promise<BetaScreenshotResult> {
    return { data: await this.display.pngBase64(), mediaType: "image/png" };
  }

  protected override async cursor_position(
    ctx: BetaToolsetCallContext,
    input: BetaComputerCursorPositionInput
  ): Promise<BetaComputerCursorPositionResult> {
    const { x, y } = await this.display.cursor();
    return { x, y };
  }

  override async close(): Promise<void> {
    await super.close();
    await this.display.close();
  }
}
```

`Display` is a placeholder for your own wrapper around whatever controls the desktop, such as a VNC client or `xdotool`.

Two import paths are involved. The base class, its options type, the call context and the result types live in `@anthropic-ai/sdk/helpers/beta/toolsets`. Input types live in `@anthropic-ai/sdk/resources/beta` (in the Python SDK, `anthropic.types.beta`). That holds even for the four tools whose inputs have no fields: `screenshot`, `cursor_position`, `left_mouse_down` and `left_mouse_up`. `screenshot` therefore still has a named type, `BetaComputerScreenshotInput`.

The constructor defaults `options` to an empty object and forwards it with `super(options)`. Each tool is a `protected override async` method that receives the context and the input. Write these as methods and never as arrow-function fields. Here `screenshot` hands back base64 PNG data with `mediaType: "image/png"`, and `cursor_position` hands back `{ x, y }`.

Order matters inside `close()`. Awaiting `super.close()` first ensures that no call is still using the desktop when the display connection is shut.